**Local and remote validation can disagree**

Validation of a structured outputs schema happens in the Claude Java SDK before sending (local) and in the Claude API on receipt (remote), and the two don't always reach the same verdict. With an outdated SDK version, the local check might turn down a schema that the remote check would accept. A developer who runs into that compatibility issue can switch the local check off by importing `com.anthropic.core.JsonSchemaLocalValidation` and writing this on the request builder, where `BookList` is the schema class:

```java
.outputConfig(BookList.class, JsonSchemaLocalValidation.NO)
```